The `/analyze-bond-rv` command in the LSEG Financial Analytics Plugin declares its argument hint as follows:

```
argument-hint: "<ISIN, RIC, or CUSIP> [vs benchmark]"
```

As its first step, the command tells Claude to ask the user for three things. The bond identifier or identifiers are required and can be given as an ISIN, a RIC or a CUSIP. A benchmark bond for comparison is optional. A valuation date is optional as well, and it defaults to today.